Days +4, +11 and +21 are when messages 2, 3 and 4 of an outreach sequence are scheduled, after a first message that sends immediately. The business owner sees that first message complete, subject and body, while the three follow-ups each get one row in a table with the columns #, Day, Subject and Angle. A line beneath offers more: "Full text of messages 2–4 available on request — say the word." This layout belongs to the output template of the outreach-composer skill in Anthropic's Small Business plugin.